**Moving a self-summarizing chat app to another cloud**

Migrating an app between providers can change which Claude models may summarize a conversation while it keeps running. Claude Opus 5.6, for instance, is listed on Claude Platform on AWS but not on Microsoft Foundry hosted on Azure. The feature itself is reachable in beta via the Messages API on those two, and also on the Claude API, Amazon Bedrock, Amazon Bedrock (bedrock-runtime), Claude Models on Google Cloud (Google managed) and Microsoft Foundry hosted on Anthropic. Its name is background compaction.